**Q: In our Zoom Video SDK Android client, the tiles for other participants go stale. We build the grid from a one-time snapshot of who's in the session. My hunch is we should be reacting to events instead. Am I on the right track?**

You are. For remote tiles that do not update, the Zoom plugin's Android troubleshooting guide, found in Anthropic's knowledge-work-plugins repository, advises: "Drive tile updates from participant/media events, not static snapshots." Your grid should therefore refresh when participant and media events arrive, and it should not depend on a list captured once.

A second check belongs to the same symptom. The guide says to validate the event listener registration order, so review the sequence in which your app registers its listeners while you make this change.